**Which value goes in the URL?**

Tomás is writing a small wrapper function that fetches the configuration of his company's scheduled order-report agent. He has several identifiers in front of him (one for the agent, one for its environment, one for the whole setup) and a friendly name, and he is unsure which of them the lookup needs.

The Get Deployment endpoint in the Claude API's Managed Agents beta takes exactly one path parameter: `deployment_id`, a string that is the unique identifier of the deployment. A deployment is a configured instance of an agent, and it has its own ID, such as `depl_011CZkZcDH3vPqd7xnEfwTai`. The agent's ID, which looks like `agent_011CZkYpogX7uDKUyvBTophP`, is a different value. Tomás's function therefore needs one string argument for the path:

```
GET /v1/deployments/depl_011CZkZcDH3vPqd7xnEfwTai
```

His request also sends `anthropic-beta: managed-agents-2026-04-01`.